**Which headers does the session listing endpoint take?**

List Sessions (`GET /v1/sessions`), in the Claude API's Managed Agents beta, accepts three headers that are all marked optional:

- `anthropic-version`, a string such as `2026-10-21`.
- `anthropic-beta`, an array of beta names; for this endpoint the value to send is `managed-agents-2026-04-01`.
- `anthropic-workspace-id`, a string.

A typical call to `https://api.anthropic.com/v1/sessions` sends `anthropic-version` and `anthropic-beta` together with an `Authorization: Bearer $ANTHROPIC_API_KEY` header for authentication. The equivalent call on Claude Platform on AWS also sends `anthropic-workspace-id`, written as `-H "anthropic-workspace-id: $ANTHROPIC_AWS_WORKSPACE_ID"`.